**Claude Code issue links on GitHub and GitHub Enterprise**

*We run GitHub Enterprise on our own hostname. When Claude mentions `owner/repo#123` in Claude Code, will the link open our server or public GitHub?*

It opens your server, provided your repository's git remote points there. For a remote on github.com or on a GitHub Enterprise host, Claude Code links the reference using this pattern:

```
https://<host>/owner/repo/issues/123
```

Here `<host>` is the host of the repository that Claude Code identifies from your git remote. A github.com remote therefore produces `https://github.com/owner/repo/issues/123`, and an Enterprise remote produces the same path on your Enterprise host. Because the host comes from your remote, a reference to a project hosted elsewhere also links to your host. Clicking requires a terminal that supports hyperlinks.